Position Details is a table in the offer letter template of the job-post-builder skill, part of Anthropic's Small Business plugin. It has seven rows: position title, department, reports to (the manager's name and title), employment type (full-time or part-time), FLSA status (exempt or non-exempt), start date and work location. For work location the choices are an office address, remote or hybrid, with the on-site days specified if applicable.